**Three of my ideas for speeding up our Claude API workload never got tested. Leave them out of the write-up?**

Not if they bear on the decision. Name those and mark them as untested, because hiding what wasn't tried is a known failure mode in latency reporting. A reader choosing a configuration needs to know which relevant options have no measurement behind them.

The opposite mistake is padding, where every conceivable option gets a line and the important ones get lost among items that don't matter. Aim for the handful of things that affect the choice, whether tested or not. In a report, "What was tried" holds the options you looked at and what happened with each, and "What's left, and the next step" covers the remainder.